**My Zoom RTMS SDK join call is throwing an "Invalid status" error. What am I supposed to do with that?**

That message means the SDK is in an invalid state, and the suggested handling is to wait and try again. The RTMS lifecycle document in the Zoom plugin (anthropics/knowledge-work-plugins repository) includes an example, taken from the Arlo sample, that wraps the join in try/catch:

```javascript
try {
  client.join(payload);
} catch (error) {
  if (error.message?.includes('Invalid status')) {
    console.warn('SDK in invalid state, waiting to retry...');

    setTimeout(() => {
      handleRTMSStarted(payload);
    }, 2000);
  }
}
```

The retry fires after 2000 ms and calls `handleRTMSStarted(payload)`, the handler for RTMS started events. It happens only when the error message includes 'Invalid status'.